Sofia's Claude Code sessions involve more than one-off commands. Claude runs a build that launches a compiler, watches a long job in the background, and hands some work to subagents. She wonders which of these stay under the operating system limits she enabled.

Claude acts through tools, and Claude Code's Bash sandboxing covers the three that run shell commands:

* **Bash** runs shell commands such as builds and tests.
* **PowerShell** runs PowerShell commands, if she turns on the PowerShell tool.
* **Monitor** runs a command in the background and streams its output to Claude.

Any program started by a Bash, PowerShell or Monitor command runs in the sandbox too, so the compiler launched by her build is limited as well. Subagents use the same sandbox. Commands she excludes, command hooks and local MCP servers run outside it.